Before a meeting, a user may want a snapshot of the company, profiles of the people attending, recent signals (the plugin's listing cites product usage, engagement and intent signals), and talking points gathered together. The Common Room plugin in the Claude marketplace has a feature for assembling those four items, and its listing calls that feature Call Prep.